**Q: I use Claude Code with Amazon Bedrock, and my AWS SSO session keeps expiring in the middle of work. Can it log me back in so I don't have to do it by hand each time?**

Set `awsAuthRefresh` to the command you would run yourself, such as `aws sso login`. Claude Code uses that command to refresh the credentials in your `.aws` directory when the ones it has for Amazon Bedrock stop working. It follows three steps. It checks the current credentials against STS first, runs your command only when that check fails, and then reads the refreshed `.aws` directory. While the credentials still pass the check, the command doesn't run.

```json
{
  "awsAuthRefresh": "aws sso login --profile myprofile"
}
```